**How to start a capped research session for a multiagent agent (Python SDK)**

This procedure applies to Claude Managed Agents, which is in beta. It assumes a research agent that delegates to copies of itself, and an existing environment object `env`.

1. Give the agent the web. A research agent needs to search and fetch pages, so turn on `web_fetch` and `web_search` by name in the agent toolset, and pass this list as `tools` when creating the agent:

```python
tools = [{"type": "agent_toolset_20260401",
          "default_config": {"permission_policy": {"type": "auto"}},
          "configs": [{"name": "web_fetch", "enabled": True},
                      {"name": "web_search", "enabled": True}]}]
```

2. Leave dynamic workflows enabled. A workflow run handles work with many pieces better than a roster of delegates does. The basic self-roster setup has `"workflows": {"type": "enabled"}` in its `multiagent` block, and the `system` prompt accordingly states when a run should start. A suitable sentence is: "When a request needs dozens of sources read, start a workflow run that reads them in parallel and combines the findings."

3. Create the session from the agent returned by `client.beta.agents.create(...)`, with async tools enabled and a spending limit:

```python
session = client.beta.sessions.create(
    agent=agent.id,
    environment_id=env.id,
    async_tools={"type": "enabled"},
    budget={"type": "limit",
            "max_list_cost": {"amount": "2500", "currency": "USD"}},
)
```

4. Read the budget carefully. The `amount` field is a string counted in cents, which makes "2500" a limit of $25.00. Whatever the session's workflow runs cost counts toward that same limit, so pick a figure that leaves room for the runs that the sentence in step 2 may trigger.